**Getting a normal response object out of a long stream**

Long Claude API calls are streamed, yet resuming a paused turn needs ordinary fields such as `content` and `stop_details`. SDK users get them by reading the final message once the stream is done; in Python that is `stream.get_final_message()`, and it returns the same fields as an unstreamed call. A client without the SDK builds the response from the events instead, with one extra rule: a block whose close is marked `incomplete: true` is excluded from `content`. Both methods are valid for Resumable Messages, currently in beta.